**When I start an interactive `claude` from inside another Claude Code session, how do I make sure the inner one gets saved like normal?**

Set `CLAUDE_CODE_FORCE_SESSION_PERSISTENCE` to `1` before launching the inner session:

```bash
export CLAUDE_CODE_FORCE_SESSION_PERSISTENCE=1
claude
```

The variable is meant for this nested situation, where one interactive Claude Code session is started within another. With it set, Claude Code saves the inner session in the usual way, and the prompt history you type there is saved along with it. An `export` like the one above holds for that terminal session, so add it to your shell's profile file if you nest sessions regularly.